Every 30,000 tokens, a hand-written function in a podcast-research assistant asks the model to condense the conversation so far. The developer would like to delete it and let the platform do the job.

The Messages API offers compaction at a token threshold: once the prompt reaches a trigger size, older context is summarized and the reply carries a compaction block to send back. As tested by Anthropic on Claude Haiku 5.5 on October 21, 2026, the default trigger is 150,000 tokens and the lowest allowed is 50,000. A 30,000-token threshold therefore cannot be carried over, and 50,000 is the closest setting.

Leaving the default has a cost on Claude Haiku 5.5, where prompts over 100,000 tokens are billed at long context prices. In that test, 45-request sessions cost $0.272 USD at 150,000 and $0.075 USD at 50,000.